**What legal use cases require, according to one Bedrock customer**

High-quality technical analysis, fast outputs, and long context windows that can process detailed documents are all needed for legal use cases, in the view of one executive quoted by Anthropic. Those needs drove his company's decision: "That's why we've chosen Claude on Amazon Bedrock as an important part of our AI strategy." The speaker was Jeff Reihl, Executive VP and CTO.